**Does Managed Agents poll a dead MCP server on some timer? Ours came back up and I want to know when the agent reconnects.**

The retry is tied to the session's status. After a connection to a Model Context Protocol (MCP) server fails, Claude Managed Agents (beta) tries it again at the next transition from `session.status_idle` to `session.status_running`. If your server has recovered, the next move from idle to running is the moment the connection gets another attempt. Until then you can still interact with the session, minus that server's tools. The original failure was reported as a `session.error` event holding the `mcp_server_name` and a `retry_status`.